`/discord:access` is the skill command for managing access and delivery in the Claude Code Discord plugin. Run with no arguments, it prints the current state: the policy, the allowlist, pending pairings and enabled channels. Its `set` form, `/discord:access set <key> <value>`, changes a config key. The keys it accepts are `ackReaction`, `replyToMode`, `textChunkLimit`, `chunkMode` and `mentionPatterns`.

```
/discord:access set ackReaction 🔨
```